A developer building an internal dashboard for a hotel group wants each Slack channel's row to show how Claude is configured and where each value originates. The response of the beta Claude API endpoint Set Up Slack Channel (`POST /v1/organizations/claude_tag/slack_channels`) supplies that. It is a `BetaClaudeTagSlackChannel` object with `type: "slack_channel"`, whose fields include `id`, `created_at`, `settings`, `slack` and `sources`. `id` is the channel's Claude Tag identifier, `created_at` the time of setup, and `slack` holds Slack's own identifiers. `settings` contains what the channel itself stores or, with `include_inherited`, what applies in the channel. For every setting, `sources` names the settings level its value comes from, so the dashboard can print that level beside the value.